A live writing assistant streams Claude's text to the browser. Its developer checks the last event of each stream for a report of lost reasoning and never finds one.

The report is `input_transformations`, the array that lists `thinking` blocks dropped or failing the preserved-thinking check on models such as Claude Sonnet 5.5. It requires the Claude API beta header `thinking-binding-controls-2026-08-01`.

In a streamed Messages API response, the array arrives at the start, on the `message` object inside the `message_start` event. It shows up again in the final `message_delta` only after a mid-stream server-side model fallback, which explains why the end of an ordinary stream lacks it. The handler should read the array from `message_start` and also check the final `message_delta` for the fallback case.